A parking-garage operator bills tenants one fee per support case handled by Claude Managed Agents, counting a case each time it hears that a session has started running. One tenant was charged four times for a single back-and-forth conversation.

The webhook `session.status_run_started` fires on every transition to `running`, so a session that stops and starts again produces it repeatedly. These are separate events, and deduplicating on the top-level event `id` removes only repeat deliveries of the same event. To bill once per case, key the charge on `data.session_id`.

The operator's logs may also show `session.status_rescheduled`. That type means a transient error occurred and the session is retrying automatically, so the app has no reason to open a replacement session. The end of a session, on completion or on error, is reported by `session.status_terminated`.